**Image size limits and coordinate conversion in the Claude API**

The image size limits of a Claude model determine whether returned coordinates can be used directly. An image within the limits is not resized, so the pixel coordinates Claude gives match the submitted file. A larger image is downscaled first, and its coordinates need converting back to the original. The limits are a 2576 px long edge and 4784 visual tokens for Claude 4.7 and later models, and a 1568 px long edge and 1568 visual tokens for all other models. Visual tokens are computed as `ceil(width / 28) * ceil(height / 28)`.